**`modifiers`: present on clicks, absent on `hover`**

`modifiers` holds a key chord down during a click, for instance `"shift"` or `"ctrl+shift"`. In the browser use tool (`browser_toolset_20260801`) on the Claude API, five members offer it as an optional input: `left_click`, `right_click`, `middle_click`, `double_click` and `triple_click`. Each takes a `target` of the `Target` shape, which can be a coordinate or a referenced element. `hover` uses that same `Target` shape, yet it performs no click and has no `modifiers` input.